**A fresh Claude Code test environment for every CI run**

To begin each CI run from a clean state, a script can create a Claude Code self-hosted environment, have the job's runner register into it, and delete it afterward. The script reaches the very endpoints behind claude.ai's **Cloud environments** admin page. Self-hosted environments are a public beta for Team and Enterprise plans, and both the create request and the delete request must carry the header `anthropic-beta: ccr-byoc-2025-07-29`.